Claude Managed Agents (beta), the managed replacement for a hand-written agent loop, is not eligible for Zero Data Retention (ZDR). One exception exists: self-hosted Managed Agents under Legacy ZDR. A Managed Agents session is a stateful resource that stores conversation history server-side, and its transcript persists until you delete it.